Several conditions halt a Terraform apply of the Amazon S3 bucket setup for Claude's Enterprise Frontier Safeguards (EFS). One is a bucket name taken in your AWS account or anyone else's. Another is a region in a separate part of AWS, such as China or AWS GovCloud (US). A third is a mismatch between the `region` variable and the region that the environment or AWS profile selects. Separately, a bucket must be in the region entered in the Claude Console to pass "Test setup". The recommended region is us-east-1, and the bucket and key land wherever `AWS_REGION` points.